**Attach Bundle (Claude Tag API, beta)**

Attach Bundle connects a Claude Tag Bundle to a Slack channel or to a Slack workspace. A Bundle holds Plugins, GitHub repository access, credentials and domains.

```
POST /v1/organizations/claude_tag/bundles/{bundle_id}/targets
```

The reach of the attachment depends on what it is attached to. A Bundle attached to a workspace can be used in the workspace and in every channel in it.